Thomson Reuters piloted Claude Cowork with Claude Enterprise across teams that don't typically build software. As reported in Anthropic's guide "Deploying Claude across your organization," the company saw a pattern in which non-developers moved further into automation and light prototyping. They did so using documents and data that they already worked with every day.